Every instruction was followed to the letter, insists the engineer behind a printer-troubleshooting chatbot, yet the connection check for his S3 bucket lists several failures. The first message begins "Anthropic could not assume the verify role", and the rest say that a role "must have the setup template's trust policy".

He may well be right. In customer-owned storage for Enterprise Frontier Safeguards (EFS, in beta), **Test setup** in the Claude Console can fail this way even when the bucket and roles were created exactly as described.

Two questions come first. Do the IAM roles have fixed names, such as `anthropic-efs-ingest`? Has this bucket ever passed **Test setup**? Fixed names on a bucket that has never passed point to an earlier setup file. Otherwise, he checks the deployed file, account ID, region and command.